**Exception thrown while holding `wait`: is the history left broken?**

*My worry with async tools on the Claude Messages API: Claude calls the wait tool, I block until a job finishes, and something throws mid-block. How does Anthropic's example Python loop keep that `tool_use` from sitting there unanswered?*

It delays storing the response. A response goes into `messages` only once each call in it has a result. During a hold, the wait call has no result yet, so the response containing it isn't stored, and an error at that moment can't leave a call unanswered.

That also simplifies cleanup: a held wait call isn't in `messages` when the loop stops, so it needs no answer. If your own loop stores responses earlier, answer the held call with `A result arrived.` alongside the `failed` result.